**Q: I dumped the environment inside my `--on-work` script. Session details are there, but I can't find the full job or its secret. Where are they?**

They are in two different places. For self-hosted Claude Managed Agents (beta), `ant beta:worker poll` feeds an `--on-work` script (the script it calls for each claimed work item) through two channels. Session details arrive as environment variables, while the work item itself arrives as JSON on standard input, so an environment dump won't show it:

```bash
#!/bin/bash
work_item="$(cat)"
echo "session: $ANTHROPIC_SESSION_ID"
```

The secret is missing by design. `ANTHROPIC_WORK_SECRET`, the work item's secret for its session, is not set by the poller. You are responsible for forwarding it.